**Reading "(subagent failed: ...)" in a Workflow result**

A line shaped like `(subagent failed: <ErrorType>: <error>)` means that one subagent raised an exception while the rest of the fan-out continued. In Anthropic's Python orchestration mode example for Claude Platform (`claude-opus-5-6`), such a failure occupies that subagent's slot in the combined output, and the Workflow tool result still has `is_error` false. The tool reports a real error in just one case, shown below: nothing usable arrived in `subtasks`. The try/except that produces the failure string sits in `run_one`, around the journaled call to `run_subagent`.

```python
if not subtasks:
    return "Workflow error: no usable subtasks were provided.", True
```